Reusing an older request body with a thinking budget against Claude Opus 5.5, Claude Opus 5.6 or Claude Sonnet 5.6 fails with a 400 from the Claude API. Switching to `disabled` does not help, since that value draws the same status code on these models. Both `budget_tokens` and `disabled` have to be removed, which leaves the one setting the three models accept: `thinking: {type: "adaptive"}`.